Most teams in a telecom company's self-service portal accept changes, but "Network Operations" refuses everything. Joining it fails with a 400, and leaving it fails with a 400 too. The key has the right scope and the user IDs are valid.

The explanation is in the group's `source_type`. A Claude Enterprise group with `source_type: "scim"` was provisioned by the company's identity provider, and that provider manages its membership. The Admin API therefore rejects both directions: `POST /v1/organizations/rbac_groups/{rbac_group_id}/members` and `DELETE /v1/organizations/rbac_groups/{rbac_group_id}/members/{user_id}` each return 400, even with `write:rbac_groups`. Such groups can still be read, so the portal can check first with the Anthropic Python SDK:

```python
import anthropic

client = anthropic.Anthropic()
group = client.beta.organization.rbac_groups.retrieve(
    "rbac_group_01UvWxYzAbCdEfGhIjKlMn"
)
if group.source_type == "scim":
    print("Change this team in the identity provider.")
```

Groups with `source_type: "direct"` accept both adds and removals through the API.